**`text` and `inputJson` events on `MessageStream`**

`text` and `inputJson` are delta events on the `MessageStream` that `anthropic.messages.stream()` returns in the Anthropic TypeScript SDK. A delta is a newly sent piece of output. `text` fires when the API sends a text delta, with a string `textDelta` and a string `textSnapshot`. `inputJson` fires when the API sends a JSON delta, with a string `partialJson` and a `jsonSnapshot` of type `unknown`. In both handlers the second parameter is the snapshot.

```ts
.on('text', (textDelta: string, textSnapshot: string) => …)
.on('inputJson', (partialJson: string, jsonSnapshot: unknown) => …)
```